**Can I treat a `user.custom_tool_result` in the event history as proof that our reviewer approved something?**

No, not in a Claude Managed Agents session with async tools (created with `async_tools={"type": "enabled"}`). There, the agent's scripts can answer calls too. If a script's calls can use a credential that the API accepts for sending results, the script can send a custom tool's result itself. Such a result proves nothing about a person's decision.

Two rules help with attribution. A result that shows up before you send yours isn't yours. For a result that appears later, the call ID doesn't show who wrote it. Keep the approval in your own record, for example a set of call IDs that your client allowed, and check it in the code that performs the action.